**Q: I've got `if` checks for every status code in my MCP tool, so all failures are covered, right? Claude still sometimes gets only "Error executing tool find_available_rooms".**

An `if` statement can't detect every problem. When the API doesn't respond, there is no response to check, and the library that calls the API raises its own exception. That exception isn't a `ToolError`, so Claude gets no explanation.

In version 2 of the MCP Python SDK, catch the exception and raise a `ToolError` instead:

```python
# Inside find_available_rooms:
try:
    rooms = await api.get("/rooms")  # call the booking API
except httpx2.RequestError:  # no response arrived
    raise ToolError(
        "The booking API isn't responding. "
        "Tell the staff member to try again later."
    )
```

Here `api` is the connection to the booking API, and `httpx2` is the library that provides it. Catch the exceptions you expect, such as a lost connection or a timeout. The SDK writes the rest to your MCP server's log.